The log volume on a research team's server filled up overnight. In the morning, their release manager sees a full list of review findings followed by `SESSION-STATE-NOT-SAVED` and an exit code of 1, and he asks whether the findings can be trusted or the review must be run again.

They can be trusted. The Claude Cookbook's `scheduled_review.py`, a scheduled reviewer on the Claude Agent SDK for Python, prints this marker when the review completed but its state could not be written, most often because the disk is full or read-only. The findings above the marker are valid, so he fixes the disk and skips the rerun.

The line that follows tells him what the next cycle will do:

- `SESSION-FILE-CLEARED`: the next run rebuilds cold, with a full review and no resumed session
- `SESSION-FILE-STALE`: the next run resumes the previous session

Either way, `SESSION-STATE-NOT-SAVED` should trigger an alert.